**Q: How does an MCP client find out which resources a server has?**

It sends a `ListResourcesRequest`, the JSON-RPC request whose method is `resources/list`. In the Model Context Protocol 2026-07-28 schema this message travels from client to server and asks for the list of resources the server has. Its shape is:

```ts
interface ListResourcesRequest {
  jsonrpc: "2.0";
  id: RequestId;
  params: PaginatedRequestParams;
  method: "resources/list";
}
```

All four members are required. `jsonrpc` is fixed at `"2.0"`, `id` is a `RequestId`, and `method` is the literal string `"resources/list"`. Note that `params` is not optional for this request, and its type is `PaginatedRequestParams`.